To confirm a fresh deployment for a real estate listings agent, a developer tries a quick smoke test against the proxy:

```bash
curl https://<proxy>:8080
```

It fails with `wrong version number`, and he starts regenerating certificates.

That effort is misplaced. For MCP tunnels on Claude Platform, currently in research preview, this result is expected. The proxy's listener on that port speaks plaintext WebSocket, and TLS takes place inside the WebSocket stream. A direct HTTPS request from curl therefore meets a listener that is not speaking TLS at the outer level.

The way to check that the tunnel works is to send a request through it from a Managed Agent or from the Messages API. A real certificate rejection looks different: the proxy logs `tls handshake failed` when Anthropic refuses its certificate during inner TLS.